A team building a warehouse inventory assistant tried out company-owned storage for Claude's safety data in a test cloud account. Everything passed on Friday. On Monday the Amazon S3 bucket no longer worked, and the account history showed that a weekend cleanup job had removed its access roles.

This failure is a known risk with customer-owned storage, the Enterprise Frontier Safeguards (EFS, in beta) feature that keeps a workspace's Sealed Safety Data in the customer's bucket. The setup depends on the bucket, its encryption key, and the roles that give Anthropic access. If something deletes any one of them, the bucket stops working.

The cloud account must therefore have no automation that deletes the bucket, the key, or the roles. Some test accounts run a cleanup job, so the developers should check with the team that manages the account before they begin the setup.